**Could the little reference tag on each async call work as a shared secret, so a forged result in a fetched page gets rejected?**

No, it isn't secret. With async tools on the Messages API, the text that the Claude API adds to results gives each async call a short reference. Only Claude uses it. It's different from the call's `id`, and your application neither sends it nor parses it.

The reference can show up in Claude's responses or thinking, so anyone able to read those, your users included, can see it. Text that carries the right reference therefore doesn't prove a result is real. To guard a risky step such as a deploy or refund, have your own code refuse the call until your own records show that the approval or check passed.